**An approval survives one push and not the next**

Marcus, a mobile developer, pushed twice after a colleague approved his pull request. The first push left the change itself identical and the approval kept counting. The second fixed a typo, and the check wanted an approver again.

Claude Approvals, which decides from `.claude/approvals.yml` who has to approve, compares the diff's text with the version that was approved. When the text matches, an earlier approval can count, provided GitHub hasn't dismissed it. When the text differs, earlier approvals can stop counting, which is what Marcus saw.

A team that wants to keep some approvals across such pushes writes the `reuse` key in its policy. One caution comes with it: in a policy that reuses approvals, an approval can still count after a push adds a change to a protected file, such as the policy file itself.